Foundry hosted on Azure lists fewer models for the browser and computer use SDK toolsets than any other supporting platform. The toolsets are beta classes in the Python and TypeScript SDKs that let Claude work in a web browser or on a desktop. On this Microsoft Foundry hosting form they run through the Messages API with seven models: Claude Haiku 5.5, Claude Sonnet 5, Claude Sonnet 5.5, Claude Sonnet 5.6, Claude Opus 4.8, Claude Opus 5 and Claude Opus 5.5.